A script that prints 128000 as the context window of Claude Opus 4.8 has read the wrong field from the Claude Models API. That number is the model's output ceiling, stored in `max_tokens`. The context window of Claude Opus 4.8 is 1000000 tokens, and for any Claude model that figure is found in `max_input_tokens`. With `client` as an Anthropic Python SDK client, the correct lookup is:

```python
context_window = client.models.retrieve("claude-opus-4-8").max_input_tokens
```